Anthropic presents its own best practices for getting the most from Claude Code in a webinar that viewers can watch on demand. The company describes the event as "an intimate technical session." Anyone looking for it will find it under the title "Claude Code Best Practices: Power User Insights from Lightspeed Portfolio Companies."